**Q: Someone signed in to our product with their Claude account, and we got an access token. Can we charge their usage with it?**

No. In Claude Platform OAuth (beta), a sign-in connection ties a person's Claude account to your app, and its access token can't bill anyone. An access token from a customer's connection, which ties the customer's Claude organization to one of your user profiles, can bill, but only that one customer. It can't be used to bill a different customer.

The phrase "a connection's OAuth tokens" covers two things: the access token that `auth.claude.com` returns for the connection, and the refresh token that it returns with `offline_access`. Endpoints, parameters, and behavior can change during the beta.